**Comparison: bills and three things that resemble them**

Anthropic's Small Business plugin (GitHub repository anthropics/knowledge-work-plugins) includes the ap-processor skill for accounts payable (AP). Its intake reference lists six document sources in order of how cleanly their data arrives: a mail AP label or folder in Gmail or Microsoft 365 (or a `bills@` alias), vendor portal notification emails, uploaded PDFs, phone photos of paper, Ramp or Expensify feeds, and vendor statements. Three of the six deliver something that is not a bill.

| Item | What it contains | What the skill tells Claude to do |
|---|---|---|
| Vendor portal notification email | A link, with no document | Ask the owner to download the invoice or forward the PDF |
| Ramp or Expensify feed item | A card charge with merchant and amount | Treat it as already paid and never stage it into a payment run |
| Vendor statement | A list of open invoices | Use it to find missing invoices and never to create entries |

Each fails to qualify for a different reason. The portal email points to an invoice that has not yet been retrieved. The card charge records money that has already been paid. The statement is a reconciliation tool, useful for checking whether any open invoice has been missed.

By contrast, the top-ranked source, the mail label, folder or alias, supplies a PDF attachment plus sender context. A missing attachment there does not settle the question, because some vendors place the invoice in the body of the message, and the skill lists this as the case to watch for.